**The Abstractions rule for Claude Opus 4.5 and Claude Opus 4.6**

Abstractions is the last of four rules in Anthropic's sample prompt to minimize overengineering. It targets the tendency of Claude Opus 4.5 and Claude Opus 4.6 to add layers a task doesn't need. The rule makes two prohibitions, one about single-use operations and one about planning for imagined needs:

```text
- Abstractions: Don't create helpers, utilities, or abstractions for one-time
operations. Don't design for hypothetical future requirements.
```